**When code execution adds nothing to a Claude API bill**

The code execution tool, which runs commands in Anthropic's sandboxed container, sometimes carries no charge of its own. In those requests, standard input and output tokens are still billed, but code execution calls cost nothing extra. The condition is checked per request and depends on the tool version: the request must include `web_search_20260209` or later, or `web_fetch_20260209` or later.